**Why there is no handler to write for web searches**

A developer who enables web searching for Claude in the Messages API never has to write code that performs the search, and never has to return a `tool_result` carrying what the search found. The reason is where the work happens: Anthropic's own infrastructure executes each search. A tool that operates this way is called a server tool, and `web_search` is one. Anyone looking for the place to plug in a search function for this tool won't find one, because none is needed.